**If I ask the TRES invoice/bill matching skill for something it doesn't cover, like connecting Xero, where does it send me?**

The `tres-invoice-bill-matching` skill in the TRES Finance plugin for Claude Code tells Claude to redirect such requests politely, and it names three other skills for specific cases. Connecting or revoking the ERP itself, such as setting up Xero, goes to `tres-settings-management`. A request to explain a transaction in narrative form belongs to `tres-tx-story`. Importing a blockchain explorer link into the TRES ledger is handled by `tres-explorer-tx-to-ledger`. The matching skill itself is meant only for explicit intent to match or close an AP/AR item, meaning a bill or invoice, against a ledger transaction, with an optional sync to the connected ERP afterward.